Turning live text previews on or off makes no difference to one data handling status in Claude Managed Agents (beta). A session read with the `event_deltas[]` opt-in and a session read through buffered `agent.message` events alone are both under a rule that spans every Managed Agents sub-feature, event deltas among them. That rule states that Managed Agents is not eligible for HIPAA.